**Which attribute should the email claim send for Claude SAML in Entra?**

Set it to user.mail. In the Claude application's SAML configuration in Microsoft Entra ID, open **Attributes & Claims** and make sure the email claim sends user.mail, or else the same attribute you will use for SCIM provisioning. If your Enterprise plan or eligible Console organization uses SCIM, the two must be identical, because a mismatch between the SCIM email and the SSO email is the most common cause of login failures for Claude.